**Worked example: one person, two Claude accounts**

Priya uses Claude at work through her company's Enterprise plan. She also has a personal Claude Pro account, which she uses with Claude Code for a hobby project. While tidying up old chats, she asks four questions.

*Why are my earlier work chats still listed?* On the Enterprise plan, as on the Team plan, the product maintains prompts and conversations so that she can see her conversation history there. The list of past chats is the intended behavior.

*What happens if I delete one?* The chat disappears from her visible history. Team and Enterprise users both have this ability. Priya should not treat the cleared list as the whole picture, because Anthropic also retains data in its backend systems.

*Can my company decide how long its data is kept?* Yes. Her employer is an Enterprise plan customer, and Enterprise plan customers can set custom retention timelines. These timelines are set for the organization's data.

*Do the same answers cover my hobby project?* She should not assume so. Anthropic counts Pro, along with Free, Max and Ultra, as a consumer product, and that classification still holds when an account from one of those plans uses Claude Code. For the personal account, Priya needs the consumer guidance in the Anthropic Privacy Center, not the deletion guidance for Team and Enterprise plans.